The `text` event of a message stream in the Anthropic TypeScript SDK provides just the delta string, meaning the newest piece of Claude's text. Subscribing with `stream.on("text", ...)` is simpler than looping over events and manually filtering for `content_block_delta`.

```typescript
const stream = client.messages.stream({
  model: "claude-opus-5-6",
  max_tokens: 64000,
  messages: [{ role: "user", content: "Suggest a name for a bakery" }],
});

stream.on("text", (piece) => process.stdout.write(piece));
await stream.finalMessage();
```